Choosing between every 30 minutes and every two hours for a weather-and-sailings digest, a ferry operator's developer wonders which option copes better with an occasional rate limit on the company's self-hosted Claude Managed Agents server.

The interval matters. When a run of a scheduled deployment meets a temporary error, such as a rate limit, the self-hosted server retries every 2 minutes for up to an hour. A schedule that runs more often than hourly gets no retries at all.

With the 30-minute option, a run that hits a rate limit isn't tried again, and the next digest comes from a later scheduled run. With the two-hour option, the server keeps retrying for up to an hour. If each digest must go out, the developer picks hourly or slower.